`Call handle error` (`-32603`) is a Zoom MCP error meaning that the tool call was accepted at the protocol layer but the server failed while handling it. The troubleshooting guide in the partner-built Zoom plugin for Claude reports one observed case, in which `recordings_list` was called without its required arguments. The fix is to re-check the required parameters against the live schema from `tools/list` and to retry with the missing arguments added.